# Reading Request Diffs: Which Changes Are Bugs?

A team running a helpdesk bot on Claude Fable 5.2 compares consecutive Claude API requests within each conversation. Under preserved thinking, a `thinking` block's `signature` binds it to the `system` prompt, `tools` and earlier messages, so any difference there needs an explanation. Four differences turned up.

**The `system` text differs in one line: `Client: 4.1` became `Client: 4.2`.** This is a bug. Client version is a per-session fact, like the date and time, account line, working directory, environment, feature flags, model version and developer-controlled instruction files. All of them have to leave both `system` and the opening message.

**A tool description now lists twelve ticket queues instead of eleven.** This is also a bug. A live listing inside a description is a re-render, and so is a refreshed token, a date or a version string. Description and schema text stay identical until the conversation ends.

**The whole `system` prompt differs, and the log says the user pressed reset.** This one is expected. A user-invoked reset is one of three points where rendering again is intended. The others are a new conversation and a request after compaction that carries no thinking blocks. The team could dismiss this diff quickly because the boundary was declared in the logs.

**Many old conversations changed right after the first two bugs were fixed.** The fix caused these. Removing the version line from `system` and the queue list from `tools` altered what running conversations had already sent, which is an edit like any other. The same applies to a fix that touches the opening message. Conversations in progress keep `system`, `tools` and the opening message from their last successful request (some exceptions exist), and the corrected text goes to new conversations.